Tomás, a backend developer, has already logged in to Google from his terminal, and now he's staring at a settings field that asks for a file location. He's about to hunt through hidden folders for something to paste into it.

He doesn't need to. Tomás is connecting Claude Desktop on 3P (19.9903.0 or later) to Claude Models on Google Cloud (Anthropic managed), the Anthropic-operated Claude API billed through Google Cloud. His earlier `gcloud auth application-default login` command saved his Application Default Credentials on the device.

To have the app use them, he opens **Developer > Configure Third-Party Inference…**, sets **Credential kind** to **Cloud vendor profile**, and leaves **GCP credentials file path** empty. With no path entered, Claude Desktop uses the gcloud credentials. Because he chose **Cloud vendor profile**, he also adds at least one full model ID under **Models**, such as `claude-sonnet-5-5`.